The Teable plugin for Claude includes three things. The first, named Teable, is a connection to mcp.teable.ai. The second is teable-app-builder, for building, changing, running and publishing a Teable app. The third is teable-assistant-ops, for operating Teable projects. Both teable-app-builder and teable-assistant-ops do their work through the `teable` command-line interface.